`upload(...)` and `fileSource(...)` are the two halves of using a PDF from the Claude Files API in a message with the Anthropic Java SDK. The first stores the file and returns a `FileMetadata`. The second takes that object's `id()` and builds a `DocumentBlockParam` that references the file. No beta header is needed on SDK 2.56.0 or later.

```java
FileMetadata meta = client.files().upload(
    FileUploadParams.builder()
        .file(Paths.get("/path/to/doc.pdf"))
        .build());

DocumentBlockParam doc = DocumentBlockParam.builder()
    .fileSource(meta.id())
    .build();
```